A translation agency drafts its first passes with Claude. The lone sysadmin tends to learn about changes to the agency's security sign-offs by accident, weeks later, and she wants them in the same alert queue as her firewall and login warnings.

Claude Platform supports this through detection rules for Security posture. The Compliance API Activity Feed records activities when Security posture changes, and rules in a security information and event management (SIEM) system can alert on those activities. Anthropic offers sample rules as a starting point.

Two things have to be in place first. The Compliance API must be enabled, and her SIEM must already be storing the Security posture activities, since the samples assume that storage exists. She then adapts a sample, such as the accepted-risk rule, into her SIEM's query language and runs it over the stored activities.